**Never picked an Anthropic profile. What name does the SDK fall back to?**

The literal name `default`. A profile is a named configuration file that the Claude SDK and the `ant` CLI read, and the active profile's name is resolved in three steps:

1. The value of `$ANTHROPIC_PROFILE`.
2. The contents of `<config_dir>/active_config`, a one-line file in the Anthropic configuration directory.
3. The name `default`.

With no variable and no `active_config` file, you land on step 3. If the file contains `production` and the variable is set to `staging-profile`, the variable wins. Watch for typos there: when `ANTHROPIC_PROFILE` names a profile that is missing, the SDK reports an error instead of trying the next credential source.